A sales operations analyst names her Zoom calls things like "Q3 review: EMEA / APAC", and the developer archiving them worries about slashes, colons and long titles ending up in storage paths.

Both the S3 and GCS upload examples in the Zoom plugin's Recording Download Pipeline (GitHub repository anthropics/knowledge-work-plugins) clean the meeting topic before using it in a filename:

```javascript
const safeTopic = topic.replace(/[^a-zA-Z0-9]/g, '_').substring(0, 50);
const key = `recordings/${meetingUuid}/${safeTopic}_${file.file_type}.${file.file_extension}`;
```

The regular expression swaps every character that is not an ASCII letter or digit for an underscore, and `substring(0, 50)` keeps the first 50 characters. Each file is then stored under `recordings/`, followed by the meeting's UUID, then the sanitized topic joined to the file type and extension. The GCS example builds the identical pattern in a variable called `filePath`.